An interactive wizard for managing subagents, with a Running tab listing the live ones and a Library tab for creating, editing, and deleting them, is available on Claude Code v2.1.197 and earlier. On later versions, you manage subagents by asking Claude or by editing the files in `.claude/agents/` and `~/.claude/agents/` yourself. The command behind both behaviors is `/agents`: older versions open the wizard, while newer ones print a reminder that points to those two routes.